**First-party plugins, the vendor plugin and cookbooks in claude-for-legal: a comparison**

The anthropics/claude-for-legal repository on GitHub is a Claude Code plugin marketplace with three kinds of content. According to its CLAUDE.md, work on it mostly means editing prompts (skills, agents, hooks), plugin metadata or cookbook config rather than application code. Each kind has its own location and its own rule.

| | First-party plugins | Vendor plugin | Managed-agent cookbooks |
| --- | --- | --- | --- |
| Count | twelve | one | five |
| Location | `<plugin>/` | `external_plugins/<vendor>/` | `managed-agent-cookbooks/<name>/` |
| Example or contents | commercial-legal, privacy-legal | CoCounsel | `agent.yaml`, `subagents/`, `steering-examples.json` |

**First-party plugins** are described in two places, so the concern is consistency. The `name`, `description` and `author` given in `marketplace.json` should be identical, field for field, to those in the plugin's `.claude-plugin/plugin.json`. Editing a description in only one of them breaks the convention.

**The vendor plugin** is built and maintained by its vendor, so the concern is ownership. Vendor-authored content should not be changed without checking with the vendor first. Whitespace normalization and formatting are usually fine, since the vendor lands changes via PR rather than mirroring a fork.

**Cookbooks** are subject to a tool-scope rule: orchestrators must not over-grant tools. Running `python3 scripts/lint-tool-scope.py` before a PR checks this. The same pre-PR routine includes a Python one-liner that loads every `**/*.json` file with `json.load`.

Two directories sit beside these three kinds of content. `scripts/` holds the lint along with `validate.py`, `orchestrate.py`, `deploy-managed-agent.sh` and `test-cookbooks.sh`, and `references/` holds the shared company-profile and dashboard templates.